**Compaction rewrites the conversation, so does it inflate the cache miss count in Claude Code?**

*I've been assuming each compaction shows up as a miss in `/usage`.*

It's counted separately. On the `Prompt cache (main)` line that `/usage` shows in Claude Code v2.1.251 or later, a miss normally means a request re-processed content the cache already held. When that happens right after Claude Code rewrote the conversation itself, either by compaction or by clearing old tool results from context, it is recorded as an expected rebuild and not as a miss. It reads like this:

```text
1 expected rebuild (compaction or tool-result clearing)
```

This part of the line is absent until the session has had at least one expected rebuild.